The Revolut X plugin, which Revolut LTD. makes for Claude, shows "Verified" as its developer tier in the Claude marketplace. The marketplace explains the label in these words: "Verified plugins come from developers whose identity Anthropic has verified." The tier therefore concerns who the developer of the plugin is.